**The narrow custom tool design and the other two options**

The narrow custom tool design gives a Claude Managed Agents (beta) agent one tool that your application runs. Your code checks each input and keeps the credential. It is one of three recommended designs for an agent that must act on untrusted input, meaning text that outsiders can write. The second is human approval, where the powerful tool gets the `always_ask` permission policy and a person approves each call. The third splits reading from acting across three agents. A support agent that reads customer tickets and looks up orders is the worked example, and it uses the narrow tool, not the split.